The recommended code-review prompt language for Claude Opus 4.8 directs the model to report all issues and leave filtering for later. Uncertain findings and low-severity findings are both included, and neither importance nor confidence is used as a filter at this stage. The prompt begins:

```text
Report every issue you find, including ones you are uncertain about or consider low-severity. Do not filter for importance or confidence at this stage - a separate verification step will do that. Your goal here is coverage: it is better to surface a finding that later gets filtered out than to silently drop a real bug.
```